# Onboarding memo: how our executor tells Claude about tabs

Welcome to the team. Our service is the executor for Claude's browser use tool (`browser_toolset_20260801`): it runs each browser call and returns a `tool_result`. This memo covers tab reporting.

Outside the four tab-management members (`new_tab`, `switch_tab`, `close_tab`, `list_tabs`), a `browser_state` block is optional. We attach one when a tab opened or closed, when the active tab moved, when a title or URL changed, or when there are `state_changes` to report. Each block lists every open tab, never only the changed ones.

The common case is a link that opens its own tab. After a click on `ref_5`, a result with `"toolset_name": "browser"` has this `content`:

```json
[
  { "type": "text", "text": "Clicked element ref_5." },
  {
    "type": "browser_state",
    "tabs": [
      { "tab_id": "tab-1", "title": "Documentation", "url": "https://example.com/docs", "active": true },
      { "tab_id": "tab-2", "title": "Pricing", "url": "https://example.com/pricing" }
    ],
    "state_changes": [{ "type": "tab_opened", "tab_id": "tab-2" }]
  }
]
```

`tab-1` is marked active because our executor left it active; opening a tab does not oblige us to mark the new one.

From that block the API builds a Tab Context footer and places it after our text and a blank line, which spares Claude a `list_tabs` call:

```text
Tab Context:
- Executed on tab_id: tab-1
- Available tabs:
  • tab_id tab-1: "Documentation" (https://example.com/docs)
  • tab_id tab-2: "Pricing" (https://example.com/pricing)
```

`Executed on` shows the call's `tab_id` input, falling back to the active tab when the call had none. The tab lines give ID, quoted title and URL, without a `(current)` marker. With an empty `tabs` list and no `tab_id` on the call, there is no tab to name and no footer.

Never write the footer yourself. Send the block freely, since the API skips tab state identical to what it already rendered.